An IT administrator at a university is tracing a Claude setting in Slack back to its origin, and he suspects one particular channel supplies it. He needs to know which field names that channel and what its value looks like.

In the Anthropic Terraform provider (public beta), the `anthropic_beta_claude_tag_slack_workspace` resource has a `sources` schema that reports the settings level each setting comes from. The `slack_channel` level exposes a read-only string, `slack_channel_id`, which is the channel's identifier and starts with `slch_`. The same field appears under three settings:

```
sources.enabled.slack_channel.slack_channel_id
sources.environment_id.slack_channel.slack_channel_id
sources.guest_policy.slack_channel.slack_channel_id
```

Here `enabled` is whether Claude is on, `environment_id` is the environment its sessions run in, and `guest_policy` is what it does while a Slack guest is present. He should expect the `slch_` prefix in all three places.